**Q: If I turn on inherited settings and a channel has never stored a reply mode, its reply mode source shows up as `default`, right?**

A: Yes. In the Anthropic Terraform provider's `anthropic_beta_claude_tag_slack_channels` data source, the reply mode describes how Claude takes part in a channel, and `items.sources.reply_mode` names the settings level it comes from. When the channel stores a reply mode, the channel is named. With `include_inherited=true` and no stored mode, the value is `default`. Only a channel stores a reply mode, and no settings level passes one on.

```hcl
data "anthropic_beta_claude_tag_slack_channels" "example" {
  slack_workspace_id = "T0123ABCD"
  include_inherited  = true
}
```